`POST /v1/organizations/users/{user_id}/sign_out`, through which Claude Enterprise organizations sign members out on the Admin API (beta), reports key problems with two statuses. It returns 401 if the key is missing, invalid, or deleted, and also if the key was created for a parent organization and isn't bound to one organization. It returns 403 if the key lacks the `write:members` scope.